**Q: Screenshot size limits for Sonnet 4.6 computer use?**

Sonnet 4.6 belongs to the Claude 4.6 model family, together with Opus 4.6 and Haiku 4.5. Anthropic's May 13, 2026 guide to computer and browser use gives two API image limits for that family:

- The long edge, meaning the image's longer side, can be at most 1568 pixels.
- The total size can be at most 1.15 megapixels.

Exceeding either limit is enough to trigger internal downscaling, so a screenshot with a long edge under 1568 pixels is still shrunk if its total area passes 1.15 megapixels. Anthropic advises downscaling screenshots yourself so that they fit both limits before you send them.